**`append()` retries in an Agent SDK `SessionStore`**

`append()` is the required `SessionStore` method that the Claude Agent SDK calls to mirror transcript entries to your own backend during a query. These mirror writes are best-effort. When `append()` rejects, the SDK sends the same batch again up to two more times, waiting a short backoff, so one batch gets three attempts at most. A timeout is handled differently: the SDK does not retry it, because the original call may still land.

```typescript
append(key: SessionKey, entries: SessionStoreEntry[]): Promise<void>;
```